**Our plan has its own letter layouts for approvals and denials. Can Anthropic's prior authorization skill use them, or are we stuck with a default?**

It can use yours. Before generating any letter, the Decision & Notification subskill of the Prior Authorization Review Skill, found in the anthropics/healthcare repository, tells Claude to check the `prior-auth-review-skill/assets/` folder for custom templates. When a template exists for the type of decision being issued, Claude is to read it and use it as the base for the letter. When none is found, the instruction is to generate a nicely formatted PDF using the placeholders defined in the reference file `notification-letter-templates.md`, which also holds the template instructions. Either way, the skill's required AI-assisted draft disclaimer still goes at the top of the letter.